Moving Messages API code off Claude Mythos 5.1 and onto its successor can involve two model names. The first is the request's own ID: swap `claude-mythos-5-1` for `claude-mythos-5-2`. The second appears only if the request uses the beta advisor tool, where an executor model consults an advisor model. A Claude Mythos 5.2 executor accepts just two advisors, Claude Mythos 5.2 and Claude Fable 5.2, so the advisor's `model` becomes either `claude-fable-5-2` or `claude-mythos-5-2`.